# Worked example: clearing a month of backlog with Intuit QuickBooks in Claude

Dana runs a small online shop in the United States and hasn't touched November's books. She uses Intuit QuickBooks in Claude, the plugin for categorizing transactions, reconciling accounts, and managing bills in QuickBooks from inside Claude. The plugin works on web and desktop for all Claude plans, some features depend on the QuickBooks plan, and Team and Enterprise members need an Owner or Primary Owner to add the plugin and connector first. Dana's QuickBooks account is already connected.

**Getting the data in.** Dana asks Claude to help connect her bank account and her card. She sells through Shopify, so she brings those sales in too. Sales from services like PayPal, Stripe, and Square can also be brought in.

**Working the backlog.** She types, "Catch me up on my books for November." Catching up covers categorizing the waiting transactions, matching them to invoices and bills, and reconciling accounts against bank statements.

**Approving changes.** Dana controls when Claude asks before changing QuickBooks, a choice made per tool in connector settings. Claude proposes a change, she reviews it, and she picks among "Allow once," "Always allow," and "Decline." In Cowork the choices would read "Allow for this task," "Allow for all tasks," and "Deny." She checks the categories, since Claude can make mistakes, and selects "Allow once." Changes are logged.

**Setting a vendor rule.** To settle how a recurring vendor is categorized, she says, "My web hosting bill is always software." She reads the proposed rule before approving, because once a rule that adds transactions automatically is approved, future matches are added without asking her.